**Claude Code version requirements for advisor models**

The advisor tool, a deprecated Claude Code feature that lets Claude consult a second model during a task, has minimum versions for certain models:

| Model and role | Minimum Claude Code version |
| - | - |
| Fable 5.2 | v2.1.321 |
| Fable 5.1 | v2.1.257 |
| Sonnet 5.5 as advisor for an Opus 4.7 or Opus 4.8 main model | v2.1.287 |
| Haiku 5.5 as main model or as advisor | v2.1.293 |

Beyond the version, Fable models also require Fable access.